**Our security team and our platform team both want to push Claude Code policy, and we keep stepping on each other in one file. Is there a way to split it up? We'd also like to stop that custom URL handler from being registered.**

Yes to both, as of Claude Code 2.1.83. That release added a drop-in directory called `managed-settings.d/`, which sits alongside the organization policy file `managed-settings.json`. Each team can deploy its own independent policy fragment there, and Claude Code merges the fragments in alphabetical order.

For the URL handler, the same version introduced the `disableDeepLinkRegistration` setting. It prevents Claude Code from registering the `claude-cli://` protocol handler, which is the scheme that its deep links use.